**Asking Claude to design a freezer alarm**

A device that reads a probe in a −80 °C freezer and sounds above −70 °C makes a hard test for Claude, which is asked for the circuit diagram, parts list, case and firmware. The scientist then adds a single follow-up drawn from knowing how such devices get used, for instance what happens in a power cut. Nobody should build the result until an engineer has checked it, and samples or equipment should not depend on it for protection. The exercise comes from the "Find the limit" lesson of AI Fluency for Scientists, a beta Claude Academy course.